# Specification: error messages for a Claude Tag provisioning script

A provisioning script adds, updates, and deletes domain entries (the allow and block rules inside a Bundle) through the Claude Tag API, a beta limited to Claude Enterprise organizations. Several different failures share status `400`, so the script branches on the error code and prints a message that the operator can act on.

| Code in the `400` response | Operation | Message to print |
| --- | --- | --- |
| `domain_read_only` | Update or delete | "This entry has `read_only` set to `true`. The API can read it but can't edit or remove it." |
| `domain_limit_exceeded` | Add | "The Bundle is full at 500 domain entries." |
| No code | Add or update | "Check the request body against the three rules below." |

**Full Bundle.** The script must not judge capacity from its own records alone. Entries that people added occupy places among the 500, so a script that created 380 entries can still be refused.

**No code.** The response has no code to branch on, so the script inspects what it sent and reports which of these possible causes applies:

1. A list inside `match` has fewer than 1 or more than 100 items. An empty list breaks this rule.
2. A path pattern is shorter than 1 byte or longer than 1,024 bytes. The unit is bytes, not characters.
3. The `action` moves from allow to block, or the reverse, and the request lacks one of `ports`, `methods`, and `path_patterns`.

If none of the three fits, the script prints the request and the response unedited, because these causes are not guaranteed to be the only ones.